Writing tests, debugging failures, generating documentation, and navigating increasingly complex codebases are four activities that engineering teams found AI could take on in 2025. Together they illustrate a broader discovery, that AI could handle entire implementation workflows. Anthropic makes this claim about 2025 in the foreword of its 2026 Agentic Coding Trends Report.